**Q: Entity names in our registered agent's report never quite line up with ours, usually a stray comma. How does the corporate-legal plugin deal with that on upload, and what happens to entities missing from one side?**

With `--update --from-report`, the entity-compliance skill in anthropics/claude-for-legal has Claude match report entities to tracker entities by name and flag near-matches for your confirmation. Its example is "Acme Holdings LLC" versus "Acme Holdings, LLC", which are probably the same entity. After processing, Claude reports the number updated and matched. Entities found only in the report are listed because they may need adding to the entity table, and tracker entities absent from the report are listed with their status unchanged.

```
Updated [N] entities from report.

Matched: [N]
Unmatched (in report, not in tracker): [list — may need to add to entity table]
Not in report (in tracker, no update): [list — status unchanged]
```